**Why `model: opus` matched the session's Opus version**

Your main Claude Code conversation is on `claude-opus-4-7`, and a subagent asking for `opus` shows that same version. This is the same-family case for aliases: a family alias that matches the parent conversation's model family yields the parent's model, whether it came from the definition's `model` field or from the parameter Claude passed at launch. By default, an alias otherwise resolves to the version it points to. For a different Opus version, replace the alias in the `model` field with a full ID such as `claude-opus-5-5`.